**Writing dates in a Salesforce query**

Quotation marks are left off when a specific date appears in SOQL: a date takes the form `YYYY-MM-DD` and a datetime takes `YYYY-MM-DDThh:mm:ssZ`. A relative period needs no calendar value at all, because keywords cover it:

```
TODAY
YESTERDAY
THIS_MONTH
LAST_QUARTER
THIS_FISCAL_YEAR
LAST_N_DAYS:n
NEXT_N_DAYS:n
N_DAYS_AGO:n
LAST_N_FISCAL_QUARTERS:n
```

In the keywords that end in `:n`, a number replaces `n`. The salesforce plugin in Anthropic's claude-tag-plugins repository documents these keywords, along with more of the same kind, as SOQL date literals.